**Would a simple `is_running` boolean be enough to track a dynamic workflow in Claude Managed Agents? I only send one task.**

One task can still lead to several runs, so keep a set of IDs. In Claude Managed Agents (beta), a workflow run counts as open from its `workflow_run.created` event until its `workflow_run.status_ended` event, and `workflow_run_id` is the field that pairs the two. After a run ends, the agent takes a turn on the run's ending notice, and it can start another run in that turn. A set follows each run by its own ID. In Python:

```python
open_runs: set[str] = set()
for event in stream:
    match event.type:
        case "workflow_run.created":
            open_runs.add(event.workflow_run_id)
        case "workflow_run.status_ended":
            open_runs.discard(event.workflow_run_id)
```

A `workflow_run.error` event is not the end of a run, so it shouldn't remove anything from the set.